Requests to the Claude API can succeed while going unattributed to any end customer. An overlooked code path may never set the value, or a gateway or proxy may strip the header in transit, and nothing in the response echoes it back. Your own logs catch only part of this: they count outgoing requests that lacked a user profile ID, yet they can't show whether that `uprof_` ID reached the API.